**Where a promoted or ended MCP extension goes**

Two different outcomes take a Model Context Protocol (MCP) extension out of its stage directory: promotion into the core specification, and the end of the extension. Both lead to the same place in the `ext-<area>` repository, so an extension found there was not necessarily dropped and may now be part of the core protocol. Under SEP-3392, the lifecycle proposal created 2026-09-25, that place is `specification/archived/`.